The Control Center control for Claude for iOS, named "Open Claude", gives access to the app from the Control Center on iOS 18 and above. Adding it takes four steps:

1. Swipe down from the upper right side of the screen to open the Control Center.
2. Tap and hold to add a control.
3. Tap "Add a Control."
4. Scroll to add "Open Claude."

After these steps, Claude for iOS is accessible from the Control Center.